`/check` is a command included in Omitly, a plugin of free PDF tools in the Claude marketplace. The command checks a local PDF for sensitive content that is still exposed or recoverable, and it is meant to be used before the PDF leaves the machine. Omitly's listing notes that the check is on-device and that "the PDF never leaves your machine".